After an acquisition, an insurance software company has code in two places: one organization on github.com and another on its own GitHub Enterprise server. A developer wants Claude in Slack to work with both and needs a checklist for the admins.

Repositories added to a Claude Tag Bundle through the Claude Tag API (beta, Claude Enterprise organizations only) must be in a connected GitHub organization. What counts as connected depends on the host.

On github.com, two things must be true: the GitHub organization has Claude's GitHub App installed, and it is connected in claude.ai. Installing the app alone doesn't meet the definition.

On GitHub Enterprise, the host must be set up in claude.ai, and the GitHub organization must have that host's GitHub App installed. The admins therefore install a different app in each place: Claude's on github.com, and the host's on the Enterprise server.